**Question:** `allowed_callers`: which values are valid, and on which tools?

**Answer:** In the Claude API beta Messages endpoint (`POST /v1/messages`), `allowed_callers` is an optional array on a tool definition, and four string values are valid in it: `"direct"`, `"code_execution_20250825"`, `"code_execution_20260120"` and `"code_execution_20260521"`. The text editor tool `text_editor_20250728`, the web search tools `web_search_20250305` and `web_search_20260209`, and the web fetch tool `web_fetch_20250910` all accept the field with that same set of values. It must be written as an array, even when you supply a single value:

```json
{
  "type": "web_search_20260209",
  "name": "web_search",
  "allowed_callers": ["direct"]
}
```